The `agents` option of `ClaudeAgentOptions` registers sub-agents in the Claude Agent SDK for Python. Its value is a dict that maps each sub-agent's name to an `AgentDefinition` object. `"Task"`, the tool the main agent calls to delegate work, is included in `allowed_tools`. In this example from the Agent SDK workshop's briefing demo, the ellipses are placeholders for the full text and tool names:

```python
agents={
    "researcher": AgentDefinition(
        description="Gathers raw information about a company...",
        prompt="You are a thorough research analyst...",
        tools=[...research tools...],
        model="haiku",
    ),
    "fact_checker": AgentDefinition(...),
},
allowed_tools=["Task", ...research tools...],
```